It is Saturday, and the volunteer developer of a pet-adoption matching site sees an experiment workspace sending far more traffic than intended. Writing an admin script for a single adjustment feels like too much work.

No code is needed, because the Claude Console edits workspace rate limits directly:

1. Open the Rate limits page at `https://platform.claude.com/spending/rate-limits`.
2. Select the experiment workspace from the **Workspace** dropdown menu.
3. Click **Edit** next to the model to be limited.

The value saved for a workspace is an override, and the lower of that override and the organization-level limit applies.

If the adjustment becomes routine, the Rate Limits API does the same job from provisioning code. Its Set Workspace Rate Limits endpoint sets or clears overrides for one rate limit group, needs Admin API credentials, takes effect within about an hour, and isn't available on Claude Platform on AWS.